**The one idle event that can arrive mid-run**

Suppose an agent in Claude Managed Agents (beta) has a dynamic workflow run in progress, every thread has stopped working, and one of them needs something from your client. This is the only situation in which the session reports an idle while the run is running; otherwise the session stays `running` throughout. A thread here is a context-isolated event stream inside the session. The event your client sees in that waiting case is `session.status_idle` with the stop reason `requires_action`.